**State rules for the Claude button's label**

The Claude button's CSS (Claude Platform OAuth, beta) sets the words at weight 500 in the system's sans-serif font, 14 pixels by default, and groups its states in one rule:

```css
.claude-button,
.claude-button:link,
.claude-button:visited,
.claude-button:hover,
.claude-button:focus,
.claude-button:active {
  color: var(--claude-button-text);
  text-decoration: none;
}
```

Link, visited, hover, focus and active states therefore keep one text color with no decoration. A separate hover rule changes the background to `--claude-button-fill-hover`. Sign-in and Linked billing buttons both behave this way.